# What a workflow run changes about session threads

Most reasoning about Claude Managed Agents multiagent sessions (beta, header `managed-agents-2026-04-01`) starts from one rule: each agent works in a session thread of its own. A workflow run is a second origin of threads, and its presence alters four things.

**Identification.** Every thread carries `workflow_run_id`, which is filled in only for a run's threads. The field name and its empty value vary by SDK:

| SDK | Field | Empty value |
| --- | --- | --- |
| Python, Rust | `workflow_run_id` | `None` |
| Ruby | `workflow_run_id` | `nil` |
| Java | `workflowRunId` | `Optional.empty()` |
| Go | `WorkflowRunID` | `""` |

In the API itself the empty value is `null`.

**Capacity.** A session may hold 25 child threads at a time, but a run's threads sit outside that limit. They share the exemption with advisor consultation threads and with the primary thread, the session-level event stream.

**Status.** Ordinarily one `running` thread explains a `running` session. A run in progress can also hold the session at `running` during a stretch when none of its threads is working. The `idle` status describes a session where no thread is working and a thread waits on the client.

**Interruption.** In a session with dynamic workflows, a `user.interrupt` event ends no run, and putting a run thread's ID in `session_thread_id` stops nothing. An interrupt closes the pending tool calls of other child threads. Client code should not rely on it to close the pending calls of a run's thread.